**Decision guide: which Agent Skill fits the job**

Agent Skills give Claude specialized expertise for tasks like document creation. Choosing one in the Claude API starts with the kind of output you need.

**You need a common office file.** Use one of Anthropic's pre-built Skills. All four use the same Messages API request shape, and only the `skill_id` and the prompt change:

| Output | `skill_id` | Sample prompt |
|---|---|---|
| Presentation | `"pptx"` | Create a presentation about renewable energy with 5 slides |
| Spreadsheet | `"xlsx"` | Create a quarterly sales tracking spreadsheet with sample data |
| Word document | `"docx"` | Write a 2-page report on the benefits of renewable energy |
| PDF | `"pdf"` | Generate a PDF invoice template |

Put the chosen identifier in the `skills` list of the `container` parameter, which tells the API what Skills Claude can use. In Python, the spreadsheet case looks like this:

```python
container={
    "skills": [{"type": "anthropic", "skill_id": "xlsx", "version": "latest"}]
}
```

Here `"anthropic"` labels the Skill as Anthropic-managed, and `"latest"` picks its newest published version. Whichever of the four you select, keep the code execution tool enabled in the request.

**You have a specialized task beyond those four.** Upload your own custom Skill through the Claude API.

**You work in Claude Code.** Skills can be used there as well.

**Your project already uses another code execution tool version.** You don't have to switch versions to adopt Skills. Any current version meets the requirement, so `code_execution_20250825` works, as does `code_execution_20260521`. Set the tool's `type` to the one that belongs to the version you want.